**Q: Migrating a product-page checker from one-at-a-time Claude calls to the Message Batches API. Must I download the pages myself first and paste the text in?**

No, Claude can still do the retrieval. The Message Batches API supports the web fetch tool, which retrieves the full content of webpages and PDF documents, so you can include a `web_fetch` tool in your batch requests. A tool entry looks like this:

```json
{"type": "web_fetch_20250910", "name": "web_fetch", "max_uses": 5}
```

Put each page's URL in the user message of its request. The tool can only fetch URLs that already appeared in the conversation context, and a URL that appears only in the system prompt doesn't qualify. Web fetch tool calls in a batch are priced the same as those in regular Messages API requests.